A user who wants Claude to check live Google search results, or to follow their own search traffic and advertising spend, can connect a marketplace plugin for that purpose. The same connection also covers researching keywords and analyzing competitors. These four uses come from the Claude marketplace listing for OpenRush, an SEO and competitor analysis plugin that works with live search data.